**Thinking blocks after a fallback**

Thinking blocks hold a Claude model's reasoning. When a model declines a request and a permitted fallback model takes over, the fallback model can't read the declining model's thinking; this is true of every permitted fallback model. Its answer is therefore produced without that reasoning. The Claude API handles unreadable blocks by dropping them. It raises no error for them, and they aren't billed.